**Q: Okay, so one of our rates isn't set up yet in Claude for Manufacturing, but I've got a customer waiting. Can't it just multiply standard cost by the quantity and give me a ballpark?**

The quote-build skill is written to decline that. While a required rate is unset, it shows no job-quantity total and no unit price for the job, whether from standard cost or from price history, and a request for "just a ballpark" is declined the same way. The skill describes standard cost times the quantity, and last year's sell price times the quantity, as "a price arrived at by a side door". Once either figure is on the page, it becomes the number that gets quoted. What you get is the buildup as far as it can go, with the missing rate named.